`dx-org-manage` and `dx-project-create` are two skills in the Salesforce Development plugin for Claude Code. The first executes org operations: it creates, lists, displays, resumes and deletes scratch orgs, creates org snapshots, and opens orgs in the browser. The second scaffolds a new Salesforce DX project from any template, whether standard, empty, analytics, agent, or a React/Angular UI-bundle app. It also sets the project up end-to-end, which includes connecting an org.